**Closing the exits for injected text in the daily-brief agent**

Leaving injected text with no way out other than the destination channel is the result that the README of Anthropic's daily-brief quickstart (Claude Managed Agents) claims for two combined settings. A network allowlist alone would not be enough, because the `web_search` and `web_fetch` tools operate outside the sandbox, where the allowlist does not apply. Both tools are therefore turned off in `agent.md`. The sandbox itself can contact just the GitHub MCP server and `slack.com`, a limit defined in `environment.yaml`.